IDs such as `sys-001` and `sys-002` identify entries in an AI system register; the pattern is `sys-NNN`, and the number assigned to a new entry is whichever integer comes next in the file. That file is `ai-systems.yaml`, located in `~/.claude/plugins/config/claude-for-legal/ai-governance-legal/`. If it is absent, the first `add` command is the moment Claude creates it, starting from an empty `systems:` list. These storage rules come from ai-inventory, the EU AI Act inventory skill in Anthropic's ai-governance-legal plugin, published in the claude-for-legal repository.